**Q: Am I right that the order support evals in commerce-builder expect the agent to look an order up before saying anything factual about it?**

Yes. For the `customer-care` shopping flow, the `/add-commerce-flow` command of the commerce-builder Claude Code plugin (repository anthropics/commerce-agents) says starter eval cases should pin that order facts follow an order read, checked with `calls_one_of`. The same pattern applies to policies: policy answers follow a policy read. A third behavior concerns actions, in that the agent claims no change that no tool made. The flow's read and write tools are `get_orders`, `get_order_status` and `search_policies`.